# Handover memo: finding out who did what to a plugin

To the new administrator of our Claude Enterprise organization: colleagues will ask who changed a plugin. The Compliance API Activity Feed holds most of the answers.

*Which pipeline made this change?* Writes through the Plugins API are attributed to the API key, shown as an `api_actor` with its `apikey_` ID. Plugins and versions that the key creates carry the same actor in `created_by`. If a pipeline ran and the feed shows nothing, remember that a write changing no field or setting records nothing.

*Where did this plugin come from?* Look for `claude_plugin_created`. It follows an upload, by API or in claude.ai, or an accepted request to publish. A plugin born from a Git synchronization has only `claude_plugin_version_created`, the event for a stored version, attributed to a `system_actor`.

*Why did members get different behavior today?* Separate two events. `claude_plugin_updated` marks a new version uploaded to an existing plugin. `claude_plugin_served_version_updated` marks a change in the version members are served.

*Who removed it?* `claude_plugin_deleted` appears when the plugin is deleted on its own, through the API or in claude.ai. Other removals, such as deleting its marketplace, emit no per-plugin event.

*When did a member share their plugin?* Search for `role_assignment_granted` and `role_assignment_revoked`, which record shares given or withdrawn in claude.ai.

*Who read it?* The feed says little here. Downloading a member-owned plugin's archive emits `claude_plugin_archive_accessed`, with no guarantee of a record, and it is the only Plugins API read that gets recorded.